**Keeping the model ID easy to update**

Updating the Claude model in a notebook is easier when the ID lives in one named place. For the Python example of semantic tool search, where Claude gets a single `tool_search` tool that returns relevant tools on demand, the chosen model is `claude-sonnet-5-5`, and it is assigned to a constant:

```python
MODEL = "claude-sonnet-5-5"
```

This line belongs to the setup code of "Tool search with embeddings" in the Claude Cookbook.